**The Bedrock memory store list has a `resource_arn` field. That's the IAM role tied to the store, right? Mine is null on some of them.**

No, it isn't a role. In the response of the beta List Memory Stores (Amazon Bedrock) endpoint of the Claude API, `resource_arn` is the ARN of the memory store itself, not of an IAM role. The value never changes, and it is at most 512 characters long.

A null value is expected in one case: the store was created without an ARN. Your code should therefore treat the field as a string or null. For attaching a store to a session, use its `id` field (`memstore_...`).